# Annotated message: a wait answer, a late result and a user's question

One `user` message can do three jobs at once in a Claude API conversation with async tools. In this scenario, on a model that supports async tools, Claude called a custom indexing tool (`toolu_01`), the application answered with a running result, and Claude then called the wait tool (`toolu_02`). The indexing finished just as the user typed a question.

The message starts with these two blocks, and the user's text follows them:

```json
{ "type": "tool_result", "tool_use_id": "toolu_02", "content": "A result arrived." }
```

```json
{ "type": "tool_result", "tool_use_id": "toolu_01", "content": "Job 31 finished: 840 files indexed." }
```

**Why both results share a message.** Claude's last response contained a tool call, so the late result travels in the message that answers that call. Here the call was `wait`. A response holding a server tool call or an MCP connector call without a result yet is a different case and has its own handling.

**How the late result finds its call.** Its `tool_use_id` is `toolu_01`, the ID of the earlier call, and not the wait call's ID.

**Why there's no `status`.** This is the final result, and a final result doesn't need one. After it, the application sends nothing further for `toolu_01` and drops any straggling output from the indexer.

**What can be reordered.** The two `tool_result` blocks can swap places freely. The user's question can't move ahead of them, because `tool_result` blocks precede text in every `user` message.

**What "Job 31" doesn't establish.** The job ID matches the one from the running result, but the block is still tool output, and the application handles it as untrusted.